# Troubleshooting: reminders vanished after disabling `@` file expansion (Claude Agent SDK)

**Symptom.** You wanted `@` file mentions in prompts to stop expanding into file content, so you set `CLAUDE_CODE_DISABLE_ATTACHMENTS=1`. The mentions now arrive as plain text, but Claude no longer receives the list of skills or some other context from Claude Code.

**Cause.** That variable does more than change mentions. It turns off three system reminders, which are messages that Claude Code adds to the conversation:

- **Task list nudges**, which prompt Claude to update the task list after several turns without touching it. They exist only in sessions that have the task-tracking tools.
- **File-changed notes**, which report that a file Claude edited earlier has since changed on disk.
- **The skill list.**

The list of available subagents and background task notifications are unaffected and still arrive.

**Fix.** Remove that variable and set `CLAUDE_CODE_DISABLE_FILE_MENTIONS=1`, which stops only the expansion of mentions. It needs Claude Code v2.1.299 or later. Claude then receives the mentioned paths with a note to read them using its file tools, and your `PreToolUse` hooks see every such file read as a tool call.

In the Agent SDK, environment variables go through the `env` option, whereas settings keys go through `settings`. The TypeScript `env` option replaces the inherited environment, so spread `process.env` into it:

```typescript
import { query } from "@anthropic-ai/claude-agent-sdk";

for await (const message of query({
  prompt: "Explain what @src/app.ts does",
  options: {
    env: { ...process.env, CLAUDE_CODE_DISABLE_FILE_MENTIONS: "1" }
  }
})) {
  if (message.type === "result") console.log(message.subtype);
}
```